**How do I prompt a research agent so it can think as long as it likes but still give an answer a grader can parse?**

Separate the planning from a tagged final answer. The June 25, 2026 Claude Cookbook agentic search harness (Python, Messages API, testing `claude-sonnet-5-5`) wraps each question in `<question>` tags, allows unlimited planning and many searches, and asks for a brief answer in `<result>` tags so the grader can extract it cleanly:

```text
I want you to answer the following question.

<question>...</question>

First plan out your response. This part can be as long as needed. You may need to run many searches, this is totally fine.

Then provide a short and concise answer in <result> tags. For questions expecting multiple answers, separate them with commas.
```

Your question text replaces the ellipsis.